**`default_model` came back with nulls for `api_name` and `effort_level`. Bug?**

No, each null has a meaning. The `default_model` setting in the Compliance API's `GET /v1/compliance/organizations/{organization_id}/settings` response describes the organization-wide model and effort level for new conversations.

`api_name` names the default model, and a null there means the organization uses the model Anthropic recommends. `effort_level` is one of `low`, `medium`, `high`, `xhigh` or `max`, and a null there means the model's own default effort applies. A null field differs from a missing setting: `default_model` is omitted entirely when there is no single organization-wide default or it is not a publicly available model.